**I set `"drop_block"` with thinking disabled. Shouldn't that cover pruned screenshots?**

No. `"drop_block"` doesn't work when `thinking.type` is `"disabled"` or `"between_tools"`. If you use either on a model that accepts it, your computer use application removes every `thinking` and `redacted_thinking` block after the earliest pruned screenshot itself.

To have the Claude API drop thinking that pruning invalidates on a model with preserved thinking, send the `thinking-binding-controls-2026-08-01` beta header and use adaptive thinking:

```json
{
  "thinking": {
    "type": "adaptive",
    "block_binding": {"prefix_mismatch_behavior": "drop_block"}
  }
}
```

Include the header and these settings on the first pruned request and on every request after it.